While building a class project, a computer science student named Amara approves her app's access to Zoom, copies the short value that comes back, and goes to make tea. Fifteen minutes later the value is rejected. On her next try it works, but running the same request again fails.

That value is an authorization code. The oauth skill of the partner-built Zoom plugin, found in Anthropic's knowledge-work-plugins repository, describes it as a temporary code that is exchanged for an access token, the credential that authenticates API requests. According to the skill, the code lasts 5 minutes, which accounts for her first failure. It is also one-time use and becomes invalid after the exchange, which accounts for the second. Amara needs to exchange each code once, within 5 minutes, and then work with the access token. The skill notes that only User OAuth and Device Flow use authorization codes.